A quality director must pick people to lead AI adoption across several plants and is unsure whom to choose. TAMKO Building Products, the shingle manufacturer based in Galena, Kansas, drew on staff it already had. The company's culture has long rested on Six Sigma, an approach whose idea CEO David Humphreys summarizes as treating variation as the enemy and data as the way to fight it.

TAMKO turned its Six Sigma black belts, who are mostly quantitative people, into AI and Six Sigma leads. Humphreys's reason was that they were the best equipped to drive adoption. Alongside them, TAMKO's AI Operations Task Force works with engineers and operators plant by plant. Humphreys said its leader is a former assistant general manager from the Columbus, Kansas, plant.